Subagent model and effort are set independently of the main agent's in a Claude API application, where a subagent is a separate request that handles one subtask and returns its finding. Choose both to fit the subtask in hand. The test of the choice is not how fast or cheap the subagent is in isolation: it is the seconds, quality and cost of the whole task, main agent included.